**The exchange flow of tres-wallets-upload**

The exchange flow is the branch of the tres-wallets-upload skill, part of the TRES Finance plugin for Claude Code, that connects exchange accounts to Tres Finance. It runs in six steps. EX-1 shows the integration guide and lets the user pick an exchange. EX-2 fetches that exchange's required credential fields. EX-3 collects the credentials conversationally. EX-4 adds each account to a pending queue. EX-5 asks for final confirmation, and EX-6 creates the queued accounts in a batch.